**Review notes on a colleague's plan for Claude artifacts**

Marco drafted a plan for an onboarding project using Claude artifacts, the documents, designs and pages that Claude builds beside a conversation. The reviewer's comments follow each item.

> *Plan: request a custom artifact for the handbook that four of us will write together.*

A named kind already fits. Claude Docs is best for a document that you, your teammates and Claude all write in at the same time.

> *Plan: request another custom artifact for a clickable mockup in our brand style.*

Use Claude Design, which is best for a design or clickable prototype in your brand's colors and type. Keep the custom artifact, an interactive page built from scratch for your request, for the new-hire checklist.

> *Plan: describe every checklist edit in the conversation, including fixes to single labels.*

Ask in the conversation when the change covers the whole artifact. For one part, click Comment, click the spot, type the request, and keep Send to Claude checked.

> *Plan: ask for a full redesign of the checklist once the first version is done.*

Choose Duplicate from the artifact's title menu first, so you can compare the two versions or go back.

> *Plan: copy the checklist contents out by hand, and email supporting files separately.*

An artifact can give people a file to save, like a spreadsheet or PDF of the entries. Adapt a request like "Add a button that downloads this week's priorities as a spreadsheet." People in your organization who can edit the artifact can also upload images, PDFs or spreadsheets saved as CSV.